Tickets, requirements, applications and scans in the Conviso Platform each have named tools that an MCP (Model Context Protocol) client can use. Tickets are served by `get_tickets` and `get_ticket`, and applications by `get_applications` and `get_application`. Requirements account for three names: `get_requirements`, `get_requirement` and `get_project_requirements`. For scans there is `get_scan_histories`. The plugin listing these eight tools in the Claude marketplace is the Conviso MCP Server.